**Worked example: an afternoon on Claude Code 2.1.273**

A developer named Priya updated to Claude Code 2.1.273, the release of September 15, 2026, and met five of its changes in a few hours.

She began by signing in with her Claude account. The sign-in also asked for access to her claude.ai plugins, a request that this version introduced.

Next she started a session with Remote Control enabled:

```bash
claude --remote-control
```

Typing `/remote-control` would have qualified too. Later she wanted to try a second approach, so she forked the session from the Claude app. Version 2.1.273 added forking for sessions started in either way, and the fork ran as a background session on her own computer.

Midway through the work, one of her MCP servers disconnected. Claude Code tried to reconnect automatically, gave up, and showed a notification that pointed her to `/mcp`. The same command would have been named if the server's sign-in had expired during the session, because that error was improved to say how to re-authenticate.

Claude then published an artifact, and the connection dropped after the publish had reached claude.ai. On this version the publish was re-sent safely, so it neither failed nor produced a duplicate version. A follow-up edit to the artifact's database removed one field alone, since updates no longer had to rewrite the whole document to do that.

Finally Priya ran `/autofix-pr` on a pull request. The underlying `gh pr view` call failed, and she saw gh's own rate limit error where older versions printed a generic exit-code line. Sign-in and SAML errors surfaced the same way. On a later attempt, the command explained that GitHub webhook delivery couldn't be set up because she had no linked GitHub account.